**Q: Honestly, my worry is marking. I already drown in grading, and I have no idea how to judge whether a student uses AI well. Does Teaching AI Fluency help with that?**

It addresses both worries. Teaching AI Fluency, a Claude Academy course for educators, teaches you to apply three kinds of assessment strategy: outcome-based, process-based, and reflection-based. You use them to evaluate the 4D competencies, which are Delegation, Description, Discernment and Diligence from the 4D AI Fluency Framework. On workload, the course teaches you to design authentic, iterative assignments that develop students' AI Fluency while keeping grading manageable.